**Q: We're writing a small cleanup tool for Zoom Contact Center inboxes. Sometimes we'll want messages across the whole account, sometimes one inbox, sometimes just one message. Which endpoints fit each case?**

The Zoom Contact Center API handles inbox messages at exactly those three levels. For the account, `/contact_center/inboxes/messages` takes GET to list an account's inbox messages and DELETE to delete inbox messages. For one inbox, `/contact_center/inboxes/{inboxId}/messages` takes GET to list and DELETE to delete that inbox's messages. For one message, add its ID to the path and send DELETE.

```
GET    /contact_center/inboxes/messages                         listInboxesMessages
DELETE /contact_center/inboxes/messages                         inboxesMessagesDelete
GET    /contact_center/inboxes/{inboxId}/messages               listInboxMessages
DELETE /contact_center/inboxes/{inboxId}/messages               inboxMessagesDelete
DELETE /contact_center/inboxes/{inboxId}/messages/{messageId}   inboxMessageDelete
```

The three delete operation IDs differ only in which words are plural.